New permission rules, additional directories, hooks, skill overrides, an agent switch or an ultracode change sent to a running TypeScript Agent SDK session all wait for the following turn. The keys involved are `permissions` rules, `permissions.additionalDirectories`, `hooks`, `skillOverrides`, `agent` and `ultracode`. A change to `fastMode` is in effect no later than the next turn, and switching it off may land earlier. This timing belongs to `applyFlagSettings()`, a `Query` method that works only in streaming input mode.